**Q: A teammate shared an artifact with me. Do I have to copy its contents into Claude Code by hand so Claude can use it?**

No copying is needed. When someone shares an artifact with you (a live page published to claude.ai from Claude Code), Claude can read it. Either give Claude the artifact's URL, or run `/artifacts`, which includes artifacts shared with you, and attach it from there.

Claude Code can also save the page's full source to a local file, and Claude can open that file. You may be asked to approve the read in some situations, for example in plan mode when someone else in your organization made the artifact.